The `health` section of a self-hosted Claude Managed Agents server's settings ties the readiness probe to the inference credential, the credential that the server uses with its inference provider for model calls. `health.check_interval` (`CMA_HEALTH__CHECK_INTERVAL`) is how often the credential is checked, `60s` by default and `5s` at minimum. `health.upstream_affects_readiness` (`CMA_HEALTH__UPSTREAM_AFFECTS_READINESS`), `true` by default, makes the probe answer `503` while the provider rejects the credential.

```yaml
health:
  check_interval: 30s
  upstream_affects_readiness: true
```